**Making one plugin required for one group in Claude Desktop 3P**

To set a single plugin to a level such as **Required** for one group while the rest of its marketplace stays at the organization-wide level, you don't need to duplicate the marketplace. Begin by bringing all devices to Claude Desktop 20.3155.0 or later; older versions add no plugins at all from a marketplace carrying such a level. Then open the group's permission policy in the Enterprise Admin Console, type the plugin's name as given in `marketplace.json`, and pick the level in the **Installation by plugin** table.